**Q: I'm making a GitHub token for `mcp-publisher`. Surely it needs repo access so the MCP Registry can look at my server's code?**

It doesn't. A GitHub Personal Access Token used to authenticate to the official MCP Registry needs no repository scopes, whether it is classic or fine-grained, because the registry never reads or writes your code.

What the token does need, if you want to publish under an organization namespace such as `io.github.<orgname>/*`, is permission to read your organization role. Grant `read:org` on a classic token, or Organization permissions → Members → Read-only on a fine-grained token. Lacking that, the token still publishes to your personal namespace, while organization publishing is silently unavailable. Pass it like this:

```bash
mcp-publisher login github --token <YOUR_TOKEN>
```

The MCP Registry is currently in preview.